The tracing gateway that Daniel's team runs accepts traces at `/ingest/traces`, and he wonders where Anthropic's deliveries will actually land. Two fields of a Claude API telemetry destination (a registered OpenTelemetry collector) settle it.

`endpoint_url` is the base URL of the OTLP/HTTP endpoint and comes back exactly as it was registered. While `traces.endpoint_url` is `null`, traces are posted to that base with `/v1/traces` added, so `https://gateway.example.com` receives them at `https://gateway.example.com/v1/traces`. Once `traces.endpoint_url` holds a full URL, the API posts there and appends nothing.

Daniel therefore sends both values to `POST /v1/organizations/telemetry_destinations`. The traces URL must share the base URL's scheme, host and port.

```json
{
  "endpoint_url": "https://gateway.example.com",
  "workspaces": { "type": "all" },
  "traces": {
    "endpoint_url": "https://gateway.example.com/ingest/traces"
  }
}
```